A project that still calls Claude Sonnet 3.7, or another Sonnet model older than Claude Sonnet 4, is covered by an existing set of steps for reaching Claude Sonnet 5.6. In the Claude Sonnet 5.6 migration guide for Messages API code, the starting model is chosen under **Migrating from**. For any of these earlier Sonnet models, the option to select is Claude Sonnet 4.